**Q: Can I get a 6-second Sora 2 clip from QuickDesign?**

No. In QuickDesign, the command-line tool for AI image and video generation, Sora 2 Image-to-Video (slug `sora2-i2v`) works on a discrete duration grid of `4`, `8` or `12` seconds and nothing else. The QuickDesign skill in the anthropics/claude-plugins-community repository spells out that lengths such as 5, 6 or 9 seconds are unavailable and advises planning accordingly. A shot conceived at 6 seconds has to be reworked to fit one of the three supported lengths before it is generated with Sora 2, with 4 and 8 seconds being the nearest options.